**Q: I'm new to Claude Code's self-hosted Agent Proxy. Where do its settings go, and which one is mandatory?**

The proxy reads its settings from environment variables when it starts, so set them before you run `claude self-hosted-agent-proxy run`. The variable marked as required is `SELF_HOSTED_AGENT_PROXY_CA_FILE`, the path of the PEM file for the interception certificate authority (CA). Without it, `run` exits with status 2 and the message `invalid setting: SELF_HOSTED_AGENT_PROXY_CA_FILE: required`.

`SELF_HOSTED_AGENT_PROXY_KEY_FILE` holds the path of the Agent Proxy key file. `run` defaults it to `/etc/agent-proxy/agent-proxy-key`, so set it only if your key is somewhere else. A missing key exits with status 78. The default listener also needs TLS set up before the proxy starts.

```bash
export SELF_HOSTED_AGENT_PROXY_CA_FILE=/etc/agent-proxy/ca.pem
```